**Q: My dependency only has `2.0.0-beta.1` so far and my constraint is `^2.0`. Shouldn't the beta count as 2.0?**

It doesn't. A version range on a Claude Code plugin dependency leaves out pre-release versions such as `2.0.0-beta.1` unless you explicitly opt in. You opt in by adding a pre-release suffix to the range, for example `^2.0.0-0`:

```json
{ "name": "secrets-vault", "version": "^2.0.0-0" }
```

With `^2.0` the beta isn't a match, while `^2.0.0-0` tells Claude Code that pre-release versions are acceptable. Put the entry in the `dependencies` array of your plugin's `.claude-plugin/plugin.json`, as you would any constrained dependency.